**A stored environment ID that outlives a change**

An environment that was active when it was assigned to a Slack channel may be archived later, and responses will still show its ID. The same holds for a model that changes after it was saved: the stored value continues to appear. The cause is write-time-only validation, which the Claude Tag API (beta, Claude Enterprise only) applies to its `environment_id` and `model` settings.